**How TAMKO Building Products organized its AI program**

TAMKO Building Products, a maker of asphalt roofing shingles headquartered in Galena, Kansas, runs its AI work with named owners. Chairman and CEO David Humphreys told Anthropic in an interview that the company gave AI real owners in the same way it would any other operational priority.

Two of those owners cover technology and money. An AI Architect inside the IT department builds and secures the connections to TAMKO's systems. An executive steering committee meets monthly to make sure the company spends first on the work with the biggest payback.

Two more cover adoption. TAMKO's culture has for decades drawn on Six Sigma, a quality discipline that Humphreys summarizes as using data to fight variation in manufacturing. The company's Six Sigma black belts, mostly quantitative people, became AI and Six Sigma leads, because Humphreys considered them the best equipped to drive the effort. Alongside them, the AI Operations Task Force works with engineers and operators plant by plant.

Training is scaled to what an employee does with the tools. The basics take two hours, while people building with Claude Code get about 40 hours. Lunch and learns run every two weeks, and the most advanced users have a monthly session.

Humphreys describes a division of labor between staff and software in TAMKO's manufacturing improvements: "Our people made the changes. AI did the heavy lifting of figuring out what to change."